Building a Windows Zoom Meeting SDK app with CMake instead of Visual Studio property pages means linking `sdk.lib`, `JsonCpp::JsonCpp` and `CURL::libcurl`, after locating the two packages:

```cmake
find_package(jsoncpp CONFIG REQUIRED)
find_package(CURL REQUIRED)
```

Headers come from `SDK/x64/h`, `SDK/x64/h/meeting_service_components` and `SDK/x64/h/rawdata`, while `SDK/x64/lib` and `SDK/x64/bin` serve as link directories. CMake 3.16 is the minimum version and C++11 is a required standard. All of this is set out in the alternative CMakeLists.txt template of the Meeting SDK Windows reference, in the partner-built Zoom plugin for Claude.